**`insufficient_scope` errors in MCP**

`error="insufficient_scope"` marks the challenge that a Model Context Protocol (MCP) server SHOULD send when a client's access token lacks enough scope during runtime operations. In MCP authorization version 2026-07-28 (HTTP-based transports), the status is `HTTP 403 Forbidden`, per RFC 6750 Section 3.1, and the error sits in a `WWW-Authenticate` header using the `Bearer` scheme. The other parameters are:

* `scope="required_scope1 required_scope2"`, the minimum scopes the operation needs
* `resource_metadata`, the URI of the Protected Resource Metadata document, included for consistency with 401 responses
* `error_description`, an optional human-readable explanation